The `quote-build` skill in Anthropic's Claude for Manufacturing plugin leaves schedule optimisation out of its delivery-date check and explains why. It says that producing an optimal shop schedule is a constraint-optimisation problem, and that a language model asked to do it "will return a plausible-looking answer that quietly violates constraints". The skill judges such an answer worse than returning nothing, because it looks authoritative.